Requesting a connector review again is the required follow-up after a cancellation in sign-up from your connector, the beta Signing in with Claude feature that offers **Continue with Claude** to people who add your connector. The cancellation happens when a change to your OAuth app starts an app review while a connector request is open. Timing matters for the new request: wait until the app's review has ended, and then ask for the connector review a second time.